# Code review: archiving a Managed Agents agent on Claude Platform on AWS

A teammate moved a cleanup script to Claude Platform on AWS and submitted this call to the beta Archive Agent endpoint:

```bash
curl https://api.anthropic.com/v1/agents/archive \
    -X POST \
    -H 'anthropic-version: 2026-10-21' \
    -H 'anthropic-beta: managed-agents-2026-04-01' \
    -H "Authorization: Bearer $ANTHROPIC_API_KEY"
```

**Comment 1: the agent is missing from the path.** Archive Agent takes exactly one path parameter, the string `agent_id`, which uniquely identifies the agent being archived. It belongs between `/agents/` and `/archive`.

**Comment 2: the host is for a different platform.** On Claude Platform on AWS the request goes to `aws-external-anthropic.$AWS_REGION.api.aws`.

**Comment 3: the authentication scheme differs.** Anthropic's AWS example has no bearer API key. It signs the request with AWS SigV4, using curl's `--aws-sigv4` option, the access key pair in `--user`, and the session token in an `x-amz-security-token` header.

**Comment 4: add the workspace.** The endpoint lists `anthropic-version`, `anthropic-beta` and `anthropic-workspace-id` as optional headers (a string, an array of `AnthropicBeta` values and a string). The AWS example sends all three, so this script should follow it.

The revised command:

```bash
curl https://aws-external-anthropic.$AWS_REGION.api.aws/v1/agents/$AGENT_ID/archive \
    -X POST \
    -H 'anthropic-version: 2026-10-21' \
    -H 'anthropic-beta: managed-agents-2026-04-01' \
    --aws-sigv4 "aws:amz:$AWS_REGION:aws-external-anthropic" \
    --user "$AWS_ACCESS_KEY_ID:$AWS_SECRET_ACCESS_KEY" \
    -H "x-amz-security-token: $AWS_SESSION_TOKEN" \
    -H "anthropic-workspace-id: $ANTHROPIC_AWS_WORKSPACE_ID"
```

Note that `$AWS_REGION` appears twice, once in the host name and once in the SigV4 string.